A freelance event planner spends long afternoons in her browser with Claude open beside the page she is reading, and she keeps wondering whether that little panel is a separate, lighter tool from the Claude she uses for bigger jobs on her laptop and phone. Anthropic answered that question on August 12, 2026, when it announced that the side panel of Claude in Chrome, its browser extension, is now a Claude Cowork session. It is the same session she already uses on desktop, web, and mobile for longer, multi-step work. The panel in her browser is therefore no longer a side tool with its own separate conversations; what she opens next to a venue's booking page is a Claude Cowork session like the ones she runs in the Claude apps.